**Q: Attendee join on macOS with the Zoom Meeting SDK. What order do the steps go in?**

The macOS Join/Start Pattern in the Zoom plugin (from Anthropic's knowledge-work-plugins repository) gives four steps for the attendee flow, in this order:

1. Get a short-lived signature from the backend.
2. Initialize and authenticate the SDK, then verify the callback result.
3. Join using the meeting number and passcode.
4. Register the required meeting delegates before user interaction.

Two details are easy to skip. The second step includes checking what the callback returned, so initializing and authenticating alone does not complete it. The fourth step has a timing condition: the delegates, whose callbacks the app relies on, are to be registered before the user interacts.